**Claude Security plugin as a GitHub Action: two scan modes**

The Claude Security plugin for Claude Code, kept in the anthropics/claude-plugins-official repository, can run as a GitHub Action that scans code for security vulnerabilities. It has two modes, and a repository can use either or both. A pull request review scans the changes in each pull request to catch flaws before they merge; it posts a review and, later, its suggested fixes. A scheduled scan covers the whole repository to find flaws in existing code, and its result is a report in the job summary.